**Classes, themes and icons in a WeWeb project via Claude**

The look of a WeWeb project is covered by several tools that a Claude marketplace listing names. Icons have `activateIconSet` and `checkIconNames`. The default theme has `changeDefaultTheme`. For the design system there are `createDesignSystemClass` and `createDesignSystemTokens`, while `createClass` is listed for creating a class. These six tools come with the WeWeb plugin, whose listing says WeWeb MCP gives access to all the features of WeWeb's no-code editor through Claude.